A developer at a museum group is building a review tool for the operations manager. The first version lists records of activity. The manager now asks whether it could also show the conversations that curators had in claude.ai and the documents in them.

The Compliance API covers both requests, within a limit set by organization type. It reads activity records. In Claude Enterprise, the offering for using Claude apps such as claude.ai, it can read chats and files as well. The curators work in a Claude Enterprise organization, so the wider request fits.

In a Claude Console organization, the kind used for building with the Claude API, the Compliance API provides activity records, read with a Console Admin API key created after the Compliance API is turned on. Where a parent organization holds linked organizations, the Compliance API is turned on once there and applies to all of them.